Phrases such as "master-level execution," "painstaking attention," "meticulously crafted" and "the product of deep expertise" are ones Claude is told to repeat when writing a design philosophy, the aesthetic movement behind a piece of art. The aim is to stress, more than once, that the finished work should look like countless hours of careful labor by a person at the top of their field. This requirement, headed "Emphasize craftsmanship REPEATEDLY", is a guideline of canvas-design in Anthropic's anthropics/skills repository.